**Same URL on AWS?**

*We use Claude Platform on AWS. To retrieve a Managed Agents session resource, do I still hit api.anthropic.com, and do the beta headers change?*

The host changes and those headers don't. On Claude Platform on AWS, the beta Get Session Resource endpoint lives at a regional address:

```
https://aws-external-anthropic.$AWS_REGION.api.aws/v1/sessions/$SESSION_ID/resources/$RESOURCE_ID
```

Your AWS region goes into the hostname, and the path after it matches the direct Claude API. The documented AWS example sends `anthropic-version: 2026-10-21` and `anthropic-beta: managed-agents-2026-04-01`, identical to the `api.anthropic.com` example. Authentication is different, though: the AWS request is signed with SigV4 using AWS credentials and includes an `anthropic-workspace-id` header.